**I administer a parent organization. One team's Claude Console org signed the EFS terms, so is activity now being logged for all our other orgs too?**

No. When a linked Claude Console organization (a workload organization under your parent) accepts the Enterprise Frontier Safeguards (EFS) and Enterprise Data Controls terms, the Compliance API switches on for that one organization and begins recording its activity. The parent organization is unaffected, and so are the other organizations linked beneath it. The team that accepted the terms should also know that it cannot switch the Compliance API off by itself. If it needs to discuss turning it off, the route is the Anthropic account team or Anthropic support.